Postiz, a social media automation plugin for Claude Code, is used in two steps. First the user sets the `POSTIZ_API_KEY` environment variable. After that, the user writes prompts in ordinary language. Two examples from the plugin's claude.com marketplace listing are "List all my connected social media integrations" and "Schedule a post to LinkedIn and X for tomorrow at 9am announcing our new feature".